**Runbook: changing things while Managed Agents work is under way**

On-call engineers who operate Claude Managed Agents (beta, `anthropic-beta: managed-agents-2026-04-01`) have two update calls. UpdateAgent, `POST /v1/agents/{agent_id}`, edits the saved agent configuration. UpdateSession, `POST /v1/sessions/{session_id}`, edits a single session. Find the request below that matches the ticket.

**"Remove an MCP server from this one session."** Wait until the session is `idle`, then send the new `agent.mcp_servers` through UpdateSession. The same rule covers `agent.tools`. Either change is an override that is local to the session.

**"Rename or retag the session."** UpdateSession takes `title` and `metadata`.

**"Attach another vault."** This cannot be done on an existing session. `vault_ids` is accepted at creation and rejected on update, so create a new session with the right vaults.

**"Put a cap on this uncapped session."** This is also unavailable, because `budget` can never be added once the session exists. Start a new session that has a budget from the outset.

**"Take the cap off for an hour, then restore it."** Decline the request. Sending `null` for `budget` removes the cap permanently. Offer to raise the cap instead, to a value above the list cost already consumed, remembering that the amount is in cents ("500" is $5).

**"Fix the saved agent; my update returned 409."** You supplied `version` (valid values are >= 1) and it did not match, which is optimistic concurrency at work. Retrieve the agent and retry against what you find. Omitting `version` skips the check and makes an unconditional last-write-wins update, which suits only a case where overwriting is intended.